# Design note: where the Bedrock call belongs in a Claude chat application

**Context.** A team is building a web chat application whose replies are generated by Claude through AWS Bedrock (Amazon Bedrock). This note assigns responsibilities to each part, following the typical architecture for such an application.

**Browser.** The web interface collects what the user types and submits it to the application's own server. It also displays the reply when the reply comes back. Making the request to AWS Bedrock is not one of its jobs.

**Server.** The server sits between the browser and AWS Bedrock. It receives the request that contains the user's text and then calls AWS Bedrock. The component it uses for that call is the Bedrock client, which runs on the server and sends the request onward.

**Outgoing request.** The request that the Bedrock client sends includes two items. One is the user message, meaning the text that the person submitted, such as "Define quantum computing". The other is a model ID, an identifier for the model being asked to respond. The user message originates in the chat interface, and it travels to AWS Bedrock together with the model ID.

**Return path.** The answer retraces the same route in reverse. AWS Bedrock replies to the server that made the request, and the server forwards the generated response to the user's browser, where it shows up in the chat interface.

**Resulting work.** The server needs to do three things for each chat message: accept the text from the web interface, make the AWS Bedrock request through the Bedrock client, and send the response on to the browser.